An alert that must fire while Claude Code activity is happening and a weekly trend chart need different data sources. For the alert, look at the OpenTelemetry integration, which is the option for real-time monitoring, custom metrics, and alerting. The chart can be assembled from per-day totals, without OpenTelemetry's complexity. Per-day totals, never real-time ones, come from the Claude Code Analytics API in Anthropic's Admin API.